`claude --continue` reopens the most recent Claude Code session in the current directory. It opens a background session that has finished, which requires Claude Code v2.1.257 or later, but not one that is still running. If your most recent conversation is one you moved to the background and it is still running there, Claude Code exits with that session's ID and this message:

```
Your most recent conversation is running in the background
```

Attach to the session from `claude agents`, or run `claude --resume` to pick another one.